**Q: I live in Git Bash and would like to build my Zoom Video SDK project there instead of opening Visual Studio. How should I call MSBuild?**

The Zoom plugin's Build Errors Guide for the Windows Video SDK, in Anthropic's knowledge-work-plugins repository, gives this pattern:

```bash
MSYS_NO_PATHCONV=1 "/c/Program Files/Microsoft Visual Studio/2022/Community/MSBuild/Current/Bin/MSBuild.exe" \
    YourProject.vcxproj \
    /p:Configuration=Release \
    /p:Platform=x64 \
    /t:Build \
    /verbosity:minimal
```

The prefix `MSYS_NO_PATHCONV=1` prevents path conversion issues. MSBuild.exe is called by its full path in quotes, shown here for Visual Studio 2022 Community. The command then passes the `.vcxproj` project file along with options for a Release configuration, the x64 platform, the Build target and minimal verbosity. Any path that contains spaces must be escaped or quoted.